Two options are on the whiteboard at a uniform-supply company: keep Claude Opus 5 for the order-change agent and dial it down, or move to a less expensive model. The team needs to know which saves more.

Anthropic's first search with the Claude API skill's `hillclimb` command tried both in sequence on tau2-bench retail, with prompt caching on. The start, Claude Opus 5 at default effort, cost $0.142 USD a task and passed 76.0% of the 57 held-out tasks. Setting effort to `low` saved 17%, at $0.119 USD. Switching to Claude Sonnet 5 at `low` saved 61% against the start, at $0.055 USD, and passed 75.4%. The model change was the larger lever by far. These are earlier models on one benchmark, so the team should run the same comparison on its own conversations.